**Q: Java backend. I want built-in tools, one tool of my own, and a third-party MCP server on the same Claude Managed Agents agent. Is that combination allowed, and which fields hold it?**

It is allowed, and two fields are involved. In Claude Managed Agents (beta, header `managed-agents-2026-04-01`), `tools` combines three kinds of tools: pre-built agent tools, such as the toolset `{"type": "agent_toolset_20260401"}`, MCP tools, and custom tools. The MCP servers themselves, which provide standardized third-party capabilities, are listed in a separate field whose base name is `mcp_servers`. Its spelling depends on the SDK: Java and PHP use `mcpServers`, C# uses `McpServers`, and Go uses `MCPServers`. For your Java code, the server goes under `mcpServers`. On Amazon Bedrock, some of this setup differs.